# Task review: updating a slide deck from a vendor portal

**The request.** An analyst wants current order figures taken from a vendor portal that requires a login, placed into an existing PowerPoint deck, and then announced to the team in a message. The question under review is whether Claude Chat (conversation) or Claude Cowork (delegated work) should handle it, and what has to be in place.

**Mode.** Cowork is the right choice. The deliverable is well defined and the work involves the analyst's own files and tools, which are the two conditions that favor Cowork over Chat. Similar cases include producing a document, turning a folder of inputs into a spreadsheet, assembling research from several places and acting in the browser.

**Getting the figures.** The portal is behind a login, so Claude in Chrome has to be connected. Cowork then navigates the logged-in browser and opens the portal as the analyst. Internal dashboards and login-protected forms are reached the same way. Chat cannot do this.

**Editing the deck in the application.** Operating PowerPoint itself requires computer use to be enabled, which lets Cowork launch and control native applications on the machine. That ability also serves for filling in forms in desktop tools and for clicking through software without an API. It, too, is unavailable in Chat.

**Announcing the update.** Posting a message counts as consequential, so Claude asks for the analyst's approval first, as it would before sending an email or altering a file outside the working folder. Throughout the run, the sidebar shows Claude's actions, and the analyst can interrupt and redirect whenever needed.